**`partial.rsplit(maxsplit=1)` when resuming a Claude stream (Python)**

`partial.rsplit(maxsplit=1)` splits off the last word of `partial`, the text that arrived before a Claude Messages API stream was interrupted. Unpacking the result gives `saved`, the text without that word, and `last`, the word itself. A slice then captures `gap`, the space or line break that preceded `last`. Fewer than two parts means one word or less arrived, so there is nothing to resume and `raise` re-raises the error. The code runs inside the `except` block. Resuming works for text only, on Claude 4.6 and later models.

```python
parts = partial.rsplit(maxsplit=1)
if len(parts) < 2:
    raise
saved, last = parts
gap = partial.rstrip()[len(saved) : -len(last)]
```